**Q: Can I reuse my old tests to verify a port made with the Claude Code Migration Kit?**

That depends on what they touch. In Step 6 (Match behavior), old tests that hit the public surface, meaning the CLI, API or exported interface, serve as the judge of the new code. You run them against the port, triage every failure as regression, inherited or environment by also running it against the old code, and burn the queue down. Tests that import source-language internals can't play that role. The judge is then the portable parity harness built with `prompts/00b-judge-setup.md`, which you run against both the old and the new code before diffing the results.